**Background subagents and API errors in Claude Code**

A background subagent in Claude Code runs concurrently while you continue working in the main conversation. When its run ends on an API error, for instance a usage limit or a repeated server error, Claude Code marks it failed. Claude is then sent a message with two pieces of information: the name of the API error and the last output the subagent produced.